Claude Meetings, Anthropic's product for adding Claude to video calls, was starting to roll out in beta on Team and Enterprise plans when it was announced on November 12, 2026. At that date it supported Google Meet. Anthropic said that support for other video conferencing platforms was coming soon, without naming them in the announcement.